`process.owner` is a telemetry attribute that holds the OS login name. Claude Desktop on 3P (third-party deployments) always sends it to your OpenTelemetry collector. Its value can be replaced: add a `process.owner` entry to `otlpResourceAttributes`, the name → value key (since 1.5354.0) for extra attributes on every span, metric and log, and the collector receives your value in place of the login name.